A trace URL for a Claude Managed Agents (beta) session follows the pattern `https://platform.claude.com/workspaces/default/agents/sessions/{session.ID}`. Two parts vary. The final segment is the ID of the session, and `default` is correct only when the API key belongs to the Default workspace; for a key in any other workspace, substitute that workspace's ID. In C#, with `session` returned by `client.Beta.Sessions.Create`:

```csharp
Console.WriteLine($"Trace: https://platform.claude.com/workspaces/default/agents/sessions/{session.ID}");
```